On her Mac, technical writer Beatriz asks Claude Code to file tickets through an MCP server named `issue-tracker`, and each time a form asks for the project key. She has a script that knows the answer and needs Claude Code to run it.

She registers it as an Elicitation hook, which runs when an MCP server requests user input mid-task. On macOS or Linux, she adds a command hook under `Elicitation` in her settings file, with the server name as the matcher:

```json
{
  "hooks": {
    "Elicitation": [
      {
        "matcher": "issue-tracker",
        "hooks": [
          {
            "type": "command",
            "command": "${CLAUDE_PROJECT_DIR}/.claude/hooks/answer-project-key.sh",
            "args": []
          }
        ]
      }
    ]
  }
}
```

The script is saved in the project at `.claude/hooks/answer-project-key.sh` and must be made executable:

```bash
chmod +x .claude/hooks/answer-project-key.sh
```